**Q: My coworker and I both ran `ant auth login` for the first time. She was asked to choose an organization, and I only got a workspace choice. Is my account broken?**

Nothing suggests so. On a first sign-in with Anthropic's `ant` CLI, the browser opens and you select a workspace. The organization step comes before that, and it applies only to people who belong to more than one organization. The difference you saw fits that rule:

- **Member of several organizations:** select an organization, then a workspace.
- **Member of one organization:** select a workspace.

Either way, once sign-in completes, the Claude SDK and the `ant` CLI use your credentials automatically unless `ANTHROPIC_API_KEY` is set.